The morning after a retail chain's Owner tightened phone access on its Claude Enterprise plan, store managers reported that they had no working Claude app on their phones at all. The Owner had expected one approved app to remain.

She had chosen Block unmanaged apps in the Mobile app restriction setting. That option blocks Claude for iOS, Claude for Android, and Claude in mobile browsers, and leaves Claude for Intune working. Claude for Intune, however, is available for iOS on Enterprise plans and has to be set up first. Without it, this option leaves users with no mobile app.

The fix is to set up Claude for Intune for the managers' iPhones. With Block unmanaged apps still on, they can sign in to Claude for Intune through their browser. One limit remains: links to Claude that open in a browser from Claude for Intune are blocked too.